**A zero output count on a reply full of text**

A streamed reply several paragraphs long listed its `output_tokens` as 0 in "Hosting your agent", the Claude Cookbook notebook published May 22, 2026. That figure came from the `AssistantMessage` in the post-restart run of a Python Claude Agent SDK research agent on `claude-sonnet-4-6`. Later in the same stream, the count was given as 447 output tokens, next to the run's cost in `total_cost_usd`. The message that supplied those two numbers was the final `ResultMessage`.